**A firewall blocks the revocation lookup during a Windows install of Claude Code**

Behind many corporate firewalls, a Windows machine can reach the download server yet can't look up whether that server's certificate has been revoked. When curl runs into this during a Claude Code installation, it fails with one of two codes: `0x80092012`, named `CRYPT_E_NO_REVOCATION_CHECK`, or `0x80092013`, named `CRYPT_E_REVOCATION_OFFLINE`. Seeing either one tells you the connection to the server worked and the blocked revocation lookup is what stopped it.